A read-only preview and an actual conversion are both available when a project is headed for Claude Sonnet 5.6. For the conversion, where Claude migrates the existing code, run:

```text
/claude-api migrate this project to claude-sonnet-5-6
```

For the preview, which reports what would stop working and forbids code edits, run:

```text
/claude-api list what breaks moving to claude-sonnet-5-6. Don’t edit code.
```

Only the wording after the command differs, as both requests go through `/claude-api`.